**`|| true` in a `spawn-runner` hook that uses `set -e`**

`|| true` lets a command fail without stopping a shell `spawn-runner` hook, the script that starts on-demand runners in Claude Code self-hosted environments (public beta on Team and Enterprise plans). Once `set -e` is added, the hook halts at the first non-zero command, so append `|| true` where the result is ignored, and make the command the condition of an `if` where the hook acts on the result. Never append it to the command that submits the workload: the hook would exit 0 even when the platform refuses, for example over quota, and the session would wait for a runner that was never started.